The computer use toolset, `computer_toolset_20260801`, affects two parts of an agent that moves to Claude Opus 5.6. In the request, it is declared without the beta header that the earlier tool version needed:

```python
tools=[{"type": "computer_toolset_20260801"}]
```

In the agent loop, the code processes every `tool_use` block in a turn, because Claude Opus 5.6 can send several actions at once. It reads the action from each block's `name` instead of `input.action`, and it copies each block's `toolset_name` onto the matching result. Migrating from `computer_20251124` involves some further changes beyond these.